If pip fails with `error: externally-managed-environment`, the command ran against system Python on a recent Debian, Ubuntu, or Homebrew install. The fix when setting up Claude's Python Agent SDK is to create and activate a virtual environment before installing anything:

```bash
python3 -m venv .venv
source .venv/bin/activate
pip install claude-agent-sdk
```

The `venv` command builds an environment in the `.venv` folder, and `source` activates it. The package name to give pip is `claude-agent-sdk`.